**Q: I assumed Claude Code was just a side experiment for a handful of CircleCI engineers. Was it?**

It was much broader than that. According to Anthropic's CircleCI case study, 90% of CircleCI's engineering team used Claude Code, and daily usage jumped 9x since structured adoption began. The case study describes Claude Code as having become the daily driver for the engineering team. This internal use went beyond Chunk, the autonomous maintenance agent CircleCI built with Claude: the 90% and 9x figures concern how CircleCI's own engineers worked day to day.